# Code review: MDM key names in a Claude Desktop JSON configuration file

Claude Desktop has two notations for managed settings. MDM key names are for plist or registry deployment, and an equivalent JSON shape is for a local file or bootstrap remote configuration. This draft, written for v1.24012.9 (2026-07-24), copied MDM names into the JSON file:

```json
{
  "mcpPersistentAlwaysAllowEnabled": false,
  "otlpTracesEnabled": true,
  "disableFeatureDiscovery": true,
  "toolSearchEnabled": true,
  "inferenceFoundryAuthFlow": "browser",
  "enduserAttribution": true
}
```

**Comment 1.** `mcpPersistentAlwaysAllowEnabled` ("Allow persistent tool approvals", added in v1.24012.9) nests under `mcp` in JSON.

**Comment 2.** `otlpTracesEnabled` exports traces and was beta when v1.22209.0 (2026-07-16) added it. It becomes `otlp.tracesEnabled`.

**Comment 3.** v1.21459.0 (2026-07-14) added `disableFeatureDiscovery`, which hides feature announcements, and `toolSearchEnabled`, which enables tool search. They go under `featureDiscovery` and `workspace`.

**Comment 4.** `inferenceFoundryAuthFlow`, the Entra ID sign-in flow from v1.19367.0 (2026-07-07), is `inference.credential.authFlow` with `device-code` or `browser`. That release's other enum, `microsoftAuthBroker` (the Microsoft 365 native sign-in broker), would go in `authentication.microsoftAuthBroker` as `auto` or `disabled`.

**Comment 5.** The boolean `enduserAttribution` (end-user attribution) is placed correctly. In v1.24012.0 (2026-07-21) it was top-level, as were the strings `userContentRendererUrl` (the artifact preview iframe origin), `deploymentDisplayName` and `deploymentDisplaySubtitle`. v1.25927.0 (2026-08-04) renamed it `endUserAttribution`; the old spelling stayed accepted and recorded a configuration warning.

Revised file:

```json
{
  "mcp": { "persistentAlwaysAllowEnabled": false },
  "otlp": { "tracesEnabled": true },
  "featureDiscovery": { "disabled": true },
  "workspace": { "toolSearchEnabled": true },
  "inference": { "credential": { "authFlow": "browser" } },
  "enduserAttribution": true
}
```